Typing 45 into the upload cap won't work for the developer at a cartography studio, and neither will 12.5. The field is **Largest file size (MB)** in Inference hooks, the Claude Enterprise feature whose beta file checks send uploads to an organization's AI security server for a verdict.

It takes whole numbers from 1 to 30 and defaults to 30, so the limit can go down but never above 30. One MB here is 1,048,576 bytes, which makes a setting of 12 equal to 12,582,912 bytes. The value can be entered while **Check files** is still off, then stored with **Save changes** or Enter.

The limit concerns covered files only. A file check doesn't cover every upload, so the studio can't treat this number as a cap on everything staff attach.